After enlarging part of a dashboard screenshot for Claude, a support-tools developer returns just the picture, with nothing saying which area it covers or how much it was enlarged. He would like a model for what the reply should contain.

A successful call of the Claude Cookbook's Python zoom tool returns two content blocks from `handle_zoom()`. A text block comes first and states the zoomed coordinates, the view size (the copy Claude saw), the crop's size in the original and the magnified size. A base64 JPEG image block follows:

```python
return [
    {
        "type": "text",
        "text": (
            f"Zoomed into ({x1},{y1})-({x2},{y2}) of the image you see at "
            f"{view_w}x{view_h}px: a {cropped.width}x{cropped.height}px region "
            f"of the original, returned magnified to {zoomed.width}x{zoomed.height}px."
        ),
    },
    {
        "type": "image",
        "source": {
            "type": "base64",
            "media_type": "image/jpeg",
            "data": pil_to_base64(zoomed, "JPEG"),
        },
    },
]
```

`cropped` is the region cut from the full-resolution original, `zoomed` is its magnified version, and `pil_to_base64()` encodes a Pillow image as a base64 string.